An engineering manager, Ruth, notices that her team approves the same harmless commands all day. People have begun clicking through without reading, and she worries that the one request that deserves attention will slip by with the rest.

This is prompt fatigue, and Claude Code mitigates it with allowlisting: marking frequently used safe commands so that they stop interrupting. An allowlist can be set at three levels. A per-user list suits one developer's habits, a per-codebase list suits commands specific to one project, and a per-organization list covers everyone Ruth works with. Allow rules name the tool and a command pattern, in the form `Bash(git *)`, although in Manual mode Claude Code still asks about a Bash command that it can't fully analyze.

Allowlisting trims the noise without shifting accountability. Each user remains responsible for reviewing proposed code and commands for safety before approving them.